**How `demand-draft` handles a skipped strategic block**

The `demand-draft` skill (litigation-legal plugin, Anthropic's claude-for-legal repository) checks whether the intake shows `strategic_block: skipped` or `partial`. The strategic block covers leverage, BATNA, tone and privilege filters. If it is incomplete, Claude is to prompt the user before the pre-draft gate with two options. The first is to pause and complete the block:

```
/demand-intake [slug] --resume-strategic
```

The second is to proceed anyway. The letter will then be usable but its strategic sections generic, and each section depending on a skipped question gets `[SME VERIFY: [specific question]]` inline.